Agent Battle event setup takes about 30 minutes and is done once, according to the HOST.md runbook for Anthropic's Claude Managed Agents Minecraft workshop. The first step is deploying the event server by following `event/README.md`. Fly.io is the recommended platform for its stable URL, restart button and Tokyo region; Cloud Run or any Docker host are the alternatives. Deployment produces an `EVENT_URL`, such as `https://agent-battle-tokyo.fly.dev`, and an `ADMIN_KEY` that the host chooses and must keep private. As a sanity check, the host opens `EVENT_URL/admin`, signs in with the key and confirms the status cards load.